**I keep flipping between Carta and Claude when I work through ownership questions. What does adding the Carta integration actually change for me?**

The main change is that the data comes to the conversation. Carta's integration for Claude, listed on the Claude marketplace, brings cap table and investor data directly into your AI workflow. According to the listing, you can ask questions, run scenarios and uncover insights without context switching, which is the flipping between tools that you describe. On security, the listing's own words are that "your Carta data remains secure and integrated." That assurance is the listing's claim about the integration.